A junior engineer at a fitness startup has been asked to write the code behind a live workout class screen in a Flutter app using the Zoom Video SDK. He knows he needs to connect, show video and hang up, but he is unsure what order the steps belong in.

The zoom-video-sdk-flutter skill, part of the Zoom plugin in anthropics/knowledge-work-plugins, gives the session lifecycle as five stages:

```
init -> joinSession -> media/control -> leave -> cleanup
```

Initialization comes first, followed by `joinSession`. Media and control work happens once the session is joined. Leaving and cleanup are listed as two separate stages, so his code still has a cleanup step after the user leaves the class. The skill links this sequence to its Lifecycle Workflow document, `concepts/lifecycle-workflow.md`.